**A detailed daily cost breakdown in a single request**

A finance report that needs each day's Claude spend split by workspace, model, service tier, context window, inference geo, cost type and token type does not need seven separate queries. The beta Usage and Cost Analytics API accepts all of these dimensions together. Iterating the result in the Python SDK fetches later pages automatically, so `limit=1000` sets only the page size. The call that produces the breakdown is `client.beta.organization.analytics.cost.list`:

```python
import anthropic

client = anthropic.Anthropic()

rows = client.beta.organization.analytics.cost.list(
    starting_at="2026-09-01T00:00:00Z",
    ending_at="2026-09-08T00:00:00Z",
    time_bucket_width="1d",
    group_by=["workspace_id", "model", "service_tier", "context_window",
              "inference_geo", "cost_type", "token_type"],
    limit=1000,
)

for row in rows:
    group = row.group
    print(f"{row.starting_at} {group.cost_type} {group.token_type}: {row.cost.amount}")
```